**My settings declare a GitHub marketplace pinned to a `ref`. What do I type in Claude Code so that the add command matches it?**

Write the source the way the `extraKnownMarketplaces` entry in your user or managed settings writes it. Suppose the entry's `source` object is:

```json
{ "source": "github", "repo": "acme-corp/claude-plugins", "ref": "v1.2.0" }
```

The matching command in a Claude Code session is:

```text
/plugin marketplace add acme-corp/claude-plugins#v1.2.0
```

Leaving off the `ref` counts as a different source, and so does giving the repository as an `https://github.com/` URL. Run `/plugin marketplace list` first, because Claude Code registers marketplaces declared in settings on its own, and a listed name needs no adding.